The 2026 State of AI Agents Report, a guide on claude.com, advises enterprises to prioritize technical integration and data infrastructure work upfront, "treating AI deployment as a systems challenge, not just a software purchase." It also makes a prediction for organizations across segments: those that address the technical and change management dimensions of AI agent adoption simultaneously will see faster time-to-value than those focused on technology alone.